**Q: I ran `mcp dev mcp_server.py` and two port numbers showed up in my terminal. Which address am I supposed to open?**

Open the local URL printed for the MCP Inspector itself. The `mcp dev` command from the Python MCP SDK starts a development server and tells you where to reach the inspector, its browser-based tool for testing MCP servers. In sample output from version 1 of the inspector, the terminal reported a proxy server listening on port 6277 and the MCP Inspector up and running at `http://127.0.0.1:6274`. In that output, the 6274 address is the inspector page. Because `mcp dev` now starts version 2, go by the URL your own terminal prints.